A logistics firm's reporting script uses a key for the parent organization and narrows each request with `organization_ids[]` to one subsidiary. The developer expected that subsidiary's copied sign-ins, and they never arrive.

In the Compliance API Activity Feed, sign-ins are recorded once for the parent organization, with copies for linked organizations. The key decides who sees the copies. A key restricted to one organization gets that organization's copies. A parent organization key never gets any, and filtering by `organization_ids[]` does not change this.

She has two fixes. She can switch to a key for the subsidiary, or keep the parent key and drop the filter to read the originals:

```bash
curl --fail-with-body -sS \
  "https://api.anthropic.com/v1/compliance/activities?limit=100" \
  -H "x-api-key: $ANTHROPIC_COMPLIANCE_ACCESS_KEY" \
  -H "anthropic-version: 2026-10-21"
```